# Streams in, streams out: file handling in the Anthropic Java SDK

Files enter the Claude API from Java as an `InputStream` wrapped in `com.anthropic.core.MultipartField`, and they come back as the body of a `com.anthropic.core.http.HttpResponse`.

## The inbound side

An upload wraps the field in `FileUploadParams`, and `client.files().upload(params)` answers with a `FileMetadata`. You import those two classes from `com.anthropic.models.files`. This upload sends bytes that are already in memory:

```java
FileUploadParams params = FileUploadParams.builder()
    .file(
        MultipartField.<InputStream>builder()
            .value(new ByteArrayInputStream("content".getBytes()))
            .filename("document.txt")
            .contentType("text/plain")
            .build()
    )
    .build();

FileMetadata fileMetadata = client.files().upload(params);
```

Other origins change only the calls on the `MultipartField` builder:

| Origin | Builder calls before `build()` |
|---|---|
| Local PDF | `.value(Files.newInputStream(Paths.get("/path/to/file.pdf"))).contentType("application/pdf")` |
| URL | `.value(URI.create("https://example.com/path/to/file").toURL().openStream()).filename("document.pdf").contentType("application/pdf")` |

## The outbound side

`HttpResponse` is the type of a binary response, which the SDK returns for API responses that aren't necessarily parsed as JSON. The call `client.files().download("file_abc123")` produces one. Its `body()` can be consumed in two ways, each inside try-with-resources. `Files.copy` saves the content to a path:

```java
try (HttpResponse response = client.files().download("file_abc123")) {
    Files.copy(response.body(), Paths.get(path), StandardCopyOption.REPLACE_EXISTING);
} catch (Exception e) {
    throw new RuntimeException(e);
}
```

When the destination is an `OutputStream` of any kind, `transferTo` does the job instead. Here the stream happens to be opened on a file:

```java
try (HttpResponse response = client.files().download("file_abc123")) {
    response.body().transferTo(Files.newOutputStream(Paths.get(path)));
} catch (Exception e) {
    throw new RuntimeException(e);
}
```